Learning quickly that possible misuse was flagged matters to any company offering Enterprise Frontier Safeguards (EFS) for Claude on Amazon Bedrock, because whoever holds the bucket should save a response within 7 calendar days of a Safety Case's arrival. On Bedrock, Safety Cases come only as files, which appear in the bucket's `review-cases/` location. The way to be alerted when a new one shows up is S3 event notifications.